Files produced by tools and artifacts created in a chat usually share the fate of that chat: they are deleted with it, apart from some exceptions, even when the deletion is a user's action in claude.ai. Anthropic's Compliance API then has nothing readable to match the ID, and it answers with a 404 `not_found_error` such as these:

```text
Generated file not found: 'claude_gen_file_01TbR8wAcCeFhJkLnPqStUvX'
Artifact version not found: 'claude_artifact_version_01KmNpQrSt3UvWxYz5AbCdEfG'
```